# Incremental prompt caching across a conversation

Prompt caching in the Claude API stores part of a prompt so that later requests can reuse it. A cache breakpoint is a content block marked with `"cache_control": {"type": "ephemeral"}`. In incremental caching, one of those breakpoints advances as the dialogue grows.

The Claude Cookbook tutorial "Prompt caching through the Claude API", published August 14, 2024, showed the technique with the Anthropic Python SDK and claude-sonnet-4-5. It held a four-turn conversation about *Pride and Prejudice*. The novel, about 187,000 tokens long, was placed in a cached system prompt, and on each turn a second breakpoint was attached to the newest user message.

**The opening request builds the cache.** When the first question was sent, there was nothing to reuse. That turn read 0 tokens from the cache, wrote 187,360 tokens into it, and reported 0.0% of the input prompt as cached. This is the expected behavior: the first request that carries `cache_control` only creates the cache entry, and reads start with the requests that follow.

**The second request uses it.** Turn 2, which asked who Mr. and Mrs. Bennet are, read back exactly the 187,360 tokens stored by turn 1. Its own cache write came to only 36 tokens.

**Later requests stay almost entirely cached.** Because the breakpoint was repositioned every turn, nearly all input tokens came from the cache once the first turn was over. Turns 2, 3 and 4 each reported 100.0% of the input prompt cached, and each new user message was read nearly instantly.